**My Claude app sometimes gets questions like "how much of this fever medicine can my kid have?" Is there recommended prompt text for that, or should I write my own?**

Anthropic provides ready-made text called a medication dosing block. It is a set of instructions wrapped in `<medical_guidance>` tags that you add to your system prompt if people might ask your application about medicine doses. The block has Claude give a child's over-the-counter dose from the product's label instead of from memory.

The wording differs by model. Claude Sonnet 5.6, Claude Haiku 5.5 and Claude Haiku 4.5, for example, each have different text. Pick the block written for the model your application calls and copy it exactly as written, without paraphrasing or trimming it.